**Handoff memo: reading the results of a latency run nobody watched**

To the engineer picking this up: I started `/claude-api latency-optimize` on our Claude API ticket-routing service before leaving, with this request:

```
/claude-api latency-optimize find what you can, I'm out for two hours, keep it under fifty dollars
```

The subcommand asks nothing in this situation because nobody is there to answer. The fifty dollars is my consent to spend up to that amount, and the two hours is a limit as well. Whatever it had to assume is written in the report, so read those assumptions first. The application's files stay as they were: changes are made and timed in a copy of the project and come back as patch files.

What the report can claim depends on the project:

- **An eval and a budget.** A measured search runs, cut to fit the money. A small budget buys directions with rough sizes, and the report says so.
- **A budget without an eval.** The money goes to timing the changes most likely to matter, plus the cheapest quality check the project allows. Each result is labeled "quality not checked".
- **No budget.** Reading the code that calls the API and any existing timing logs is unbilled, so that analysis gets finished. Timing changes means billed Claude API calls, so it is left as a single step ready to approve.

Do not read my fifty dollars as permission to make the service more expensive to run. It pays for measurement only. I named no cost limit per task and did not say speed at any price, so the limit is no extra cost. A change that raises the cost is a priced proposal, and it stays out of the code until we choose a limit that covers it.